Denying one of Claude's tool calls from inside the TypeScript tool runner loop takes two messages. The first is the assistant turn that the runner just yielded, and the second is a user turn that answers each tool call in it with a `tool_result`. If the second message is missing, the runner still executes the tools. The method that accepts both is `pushMessages` on the beta runner in Anthropic's TypeScript SDK:

```typescript
runner.pushMessages({ role: "assistant", content: message.content }, { role: "user", content: toolResults })
```